An organization owner at a water management agency announced that staff could now search their work mail from Claude Desktop. An hour later, a hydrologist replied that her connector list shows nothing from Microsoft at all.

In Claude for Government, the Microsoft 365 connector stays off for a member until a **Microsoft 365** card containing both a **Tenant ID** and a **Client ID** is in effect for that person. When **Microsoft 365** is missing from Claude Desktop, no such card applies to the member.

The owner fills in the card on the Config page, using the two IDs from the application registered in Microsoft Entra, and the hydrologist restarts Claude Desktop. If the entry is still absent after the restart, the owner looks her up to see which level's card she gets.